# Where Claude Code's managed settings live for Claude for Government

Claude Code, which is in early access in Claude for Government, finds an agency's sign-in through managed settings. These are a JSON document, placed by an IT administrator, that points the command-line tool at the Claude for Government gateway. Administrators should push the settings through their device management system wherever they can, pick a single location on each device, and finish before anyone starts Claude Code for the first time. With that timing, the first launch opens directly on the **Cloud gateway** screen.

The location depends on the operating system.

| Platform | File | Policy alternative |
| - | - | - |
| macOS | `/Library/Application Support/ClaudeCode/managed-settings.json` | Configuration profile in the `com.anthropic.claudecode` managed preferences domain |
| Windows | `C:\Program Files\ClaudeCode\managed-settings.json` | `REG_SZ` value named `Settings` under `HKLM\SOFTWARE\Policies\ClaudeCode` |
| Linux | `/etc/claude-code/managed-settings.json` (root required) | See the WSL note below |

A macOS profile sets the same top-level keys that the file would hold, and it expresses `env` as a dictionary of strings. The Windows registry value carries the entire JSON document. It must be machine policy, because a value under `HKEY_CURRENT_USER` does not turn on gateway sign-in. Claude Code running in Windows Subsystem for Linux (WSL) looks at the Linux path inside each distribution, unless the settings are managed from Windows with `"wslInheritsWindowsSettings": true`.

These settings reach further than the terminal. Claude Desktop runs Chat, Cowork, and Code through a Claude Code of its own, and that copy reads the deployed settings too, including any proxy values and any `requiredMaximumVersion`. An administrator who adds either one should expect it to be read on devices that run Claude Desktop.